**I never configured anything about ripgrep. I assume Claude Code's sandbox needs some separate `rg` that I install myself?**

It doesn't. When the `sandbox.ripgrep` setting is unset, which is the default, the sandbox uses the very same ripgrep binary that Claude Code does. That is the binary bundled with Claude Code, with one exception: if you set `USE_BUILTIN_RIPGREP` to `0`, the bundled copy is no longer the one in use, and the sandbox follows Claude Code's choice.

You need `sandbox.ripgrep` when you want the sandbox to use a binary of your own, for instance on a platform that requires a differently built `rg`. It takes a `command` path plus optional `args`, in user or managed settings.